Suppose an MCP server wants the user to pick exactly one favorite color through form mode elicitation under the 2026-07-28 Model Context Protocol specification. If the plain names are the values, a string property with `"enum": ["Red", "Green", "Blue"]` is enough. If each value, such as the hex code `#FF0000`, needs a label like "Red", the string property lists `const` and `title` pairs in `oneOf`. Both variants are called single-select enums.

```json
{
  "type": "string",
  "title": "Color Selection",
  "description": "Choose your favorite color",
  "oneOf": [
    { "const": "#FF0000", "title": "Red" },
    { "const": "#0000FF", "title": "Blue" }
  ]
}
```